**Handling more than one engagement in Zoom Contact Center**

Code for Zoom Contact Center messaging channels should never be written as though only one engagement exists in memory. State is keyed primarily by `engagementId`, and every time the engagement context changes, the integration restores state. The partner-built Zoom plugin for Claude sets out these requirements in its Contact Center architecture and lifecycle document under the name Context-Switching Contract.